Sign-up from your connector, part of the signing in with Claude beta, puts a dialog box in Claude in front of people who add your connector. The dialog box offers them **Continue with Claude**. Your listing does not get it automatically: the feature remains off until you ask Anthropic to enable it, and Anthropic reviews the connector first.